Webinar registration settings for a Zoom account have their own path beneath the account's settings: `/accounts/{accountId}/settings/registration`. A `GET` request there returns the settings, and a `PATCH` request updates them. The Zoom plugin for Claude, in its `references/accounts.md` inventory of the Zoom Accounts API, gives the read operation the ID `accountSettingsRegistration` and the update operation the ID `accountSettingsRegistrationUpdate`.